Dx Reporting is a plugin listed in the Claude marketplace on claude.com. It provides skills for DevExpress XtraReports, and its listing names the environments those skills address: .NET, ASP.NET Core, Blazor, WinForms and WPF, along with Visual Studio designer code patterns. The coverage therefore spans web frameworks (ASP.NET Core and Blazor), desktop frameworks (WinForms and WPF), and report layout code of the kind edited in Visual Studio.